Converting a single file, or adopting TypeScript incrementally in a JavaScript project, falls outside the scope of the migration skill in the Claude Code Migration Kit. Incremental JS→TS adoption needs no machinery, according to the skill's own description. What does fall inside is a request to move a whole codebase to another language, whether phrased as migrating, porting or rewriting, along with requests to assess whether a migration is feasible. Those requests are the intended triggers for the skill called `code-migration`.